**How `handle_user_query` compiles context**

`handle_user_query(query, collection)` is the Python function that answers chatbot queries in the March 2024 Claude Cookbook tutorial on RAG with Claude and MongoDB. It loops over the vector search results and compiles them into one human-readable string, `search_result`. Each result becomes one entry ending in a newline, built from six fields read with `result.get(field, 'N/A')`.

```python
get_knowledge = vector_search(query, collection)
search_result = ""
for result in get_knowledge:
    search_result += (
        f"Title: {result.get('title', 'N/A')}, "
        f"Company Name: {result.get('companyName', 'N/A')}, "
        f"Company URL: {result.get('companyUrl', 'N/A')}, "
        f"Date Published: {result.get('published_at', 'N/A')}, "
        f"Article URL: {result.get('url', 'N/A')}, "
        f"Description: {result.get('description', 'N/A')}, \n"
    )
```